A car-wash chain is launching a text assistant that answers questions about wash packages. Its developer can't change cloud settings and must file a ticket telling the platform team exactly what to prepare in Google Cloud.

For Claude Models on Google Cloud (Google managed), which Google operates as part of Agent Platform, the ticket should list two items. The first is a Google Cloud project that can use Agent Platform. The second concerns the identity that makes the calls: it needs an IAM role (Google Cloud's bundle of permissions) that includes this permission:

```text
aiplatform.endpoints.predict
```

Agent Platform User, `roles/aiplatform.user`, is one role that includes it, so the ticket can name that role or ask for any role carrying the permission. If the assistant will call Claude Opus 5.6, the project also needs data sharing turned on or zero data retention approved for that model, or requests return a 403 error.